**LetsFG's whole-trip pricing**

LetsFG, a travel plugin in the Claude marketplace, says it prices the whole trip and not only the air fare. Its calculation includes bags, airport transfers and Uber into the city. The listing gives the reason in these words: "so a cheap flight to the wrong airport does not fool you." Whole-trip pricing is the third step in the plugin's flight search.